**Q: Am I remembering correctly that the outcome kickoff is TODO 6 in the Research Desk workshop, and that it lives in the sessions file?**

Yes on both counts. TODO 6 of the Research Desk workshop, found in Anthropic's GitHub repository anthropics/cwc-workshops, is in `src/lib/sessions.ts`, which contains the `user.define_outcome` kickoff. The workshop builds an equity research desk on Claude Managed Agents, where each filing analyst is graded by an outcome rubric, and the outcome kickoff is one of the pieces left as a numbered `TODO(workshop-N)` stub for participants to write. The finished `src/lib/sessions.ts` is stored in the `research-desk/solutions` folder under the same path. That copy is reference material and is excluded from the app's build.